**Negative overdue totals in QuickBooks AP aging**

Negative overdue totals are a symptom of a defect in the QuickBooks accounts payable aging summary, which nets vendor credits into its aging buckets. That is the account given by the report-builder skill in Anthropic's small-business plugin, and it is why the skill rules out the summary altogether. Claude is told to pull the detail report instead, narrow it with `vendor_name` or `due_before`, and do the bucketing of rows on its own. The detail tool is named `qbo_accounting_get_ap_aging_detail`.